The plate reader / ELISA column set in the instrument-data-to-allotrope skill, part of Anthropic's Bio-Research plugin, is the standard header list for plate data flattened from hierarchical ASM JSON to CSV. Thirteen columns identify the plate, well and sample, give absorbance and concentration with their units, and add dilution factor, `cv_percent` and run metadata:

```
plate_id, well_position, sample_type, sample_id, absorbance, absorbance_unit,
concentration, concentration_unit, dilution_factor, cv_percent,
analyst, measurement_datetime, instrument_serial_number
```